**I already went through the health checklist while building my Claude API eval, so I consider that done. I'm about to launch the full run. Anything left?**

One more pass through the checklist. Whether you wrote the eval to meet it or used it to verify an existing eval, two moments call for running the audit again. The first is the one you're at now: just before the first full paid pass over the case set. The second is before round 1 of a hillclimb, the loop in which you iterate on a prompt or configuration to raise the score. A broken eval gives confident numbers in the wrong direction, and a hillclimb multiplies that error, so both are points where a defect starts to cost you.